Crisis helplines and Koko, the nonprofit that provides the safety plan tool shown in Claude, receive nothing about a user's Claude activity. Anthropic doesn't send Claude conversations to helplines or to Koko. Neither of them has any information about what the person discussed with Claude, and neither has any details about the person's account.